List Session Thread Events is an endpoint in the Claude API's beta reference for Amazon Bedrock. It is called with the GET method and lists the events that belong to one thread within a session. The path takes two parameters, `session_id` for the session and `thread_id` for the thread inside it:

```
GET /anthropic/v1/sessions/{session_id}/threads/{thread_id}/events
```

The final path segment, `events`, distinguishes this listing call from the streaming call for the same thread, whose path ends in `stream`.